Which browser Claude Cowork works in depends on what you already use. Existing users of the Claude in Chrome extension keep it as their preferred browser for Cowork. Everyone else defaults to a browser that comes inside the Claude Desktop app and requires no installation, known as the built-in browser, whose rollout is gradual. To change the choice in either direction, go to Settings > Cowork > Preferred browser and pick the one you want.